**Choosing a Claude model whose paused turns can be resumed**

A developer who wants to resume a paused turn on the Claude API needs a model from a fixed list. The one Haiku option is `claude-haiku-5-5`. Sonnet offers `claude-sonnet-5`, `claude-sonnet-5-5` and `claude-sonnet-5-6`, while Opus offers `claude-opus-4-8`, `claude-opus-5`, `claude-opus-5-5` and `claude-opus-5-6`. The remaining choices are `claude-fable-5`, `claude-fable-5-1`, `claude-fable-5-2`, `claude-mythos-5`, `claude-mythos-5-1` and `claude-mythos-5-2`. These model IDs make up the supported list for the Resumable Messages beta.